**Resolution tiers and the coordinate space of Claude's answers**

Resolution tiers group Claude models by their image limits, and those limits determine which pixel grid the returned coordinates refer to. The standard tier allows 1,568 visual tokens per image and the high-resolution tier allows 4,784. A 1075×1520 scan costs 2,145 tokens. A standard-tier model resizes it to 924×1307 and reports positions in that smaller image. A high-resolution-tier model leaves the scan at its original size, so its coordinates map directly onto the 1075×1520 file.